After two departments merge at a university, a systems administrator inherits a tangle of shared resources. She has lists of people, lists of groups and lists of permissions, but she cannot see how they join up, and she wants a picture she can explore.

The BigID plugin for Claude includes a skill for this, `bigid-access-graph`. It builds an interactive access graph from BigID Access Intelligence data, abbreviated ACI. The graph shows the relationships among four kinds of things: users, groups, permissions and data resources. Because those four appear together, it speaks to her question of how a person, a group and a resource are connected. She gets the skill by adding the BigID plugin from its Claude marketplace listing at claude.com/marketplace/plugins/bigid.